A bad run, a weaker model, a terser prompt, or a future editor who reads only the skill text: in each of these situations, according to the Claude for Legal contributing guide, a plugin-level guardrail fails to rescue a flawed skill. Any skill that gets its output right only through such a rescue is betting on the guardrail firing consistently, and the guide labels that dependence a "design smell." Hence the principle in anthropics/claude-for-legal that a skill's `SKILL.md` should tell the model what to do directly, while the guardrails in the plugin's `CLAUDE.md` catch what it missed.